**Q: Let me check I have this straight: majority rule on the MBE and MEE, my own state's rule on a state essay day?**

Yes, those are the defaults taught by the `bar-prep-questions` skill in the Law Student plugin of Anthropic's claude-for-legal repository, with one condition. On the MBE and MEE portions, the default answer is the Uniform Bar Exam (UBE)/majority rule unless the question tells you to apply state law.

On a state-specific essay day, the default is your jurisdiction's rule. The skill's examples are California's essay subjects, the NY Law Exam and the Florida state essay. Its accompanying advice to students is "Check the call of the question."